**Incoming points and the outgoing cursor position (Python)**

Points arriving from Claude are in screenshot pixels, while the pointer position your desktop reports is in display pixels. If the two sizes differ, a Python driver for the beta computer toolset has to translate each way. Inbound values (`coordinate`, `start_coordinate`) are converted before the driver acts, and a `zoom` `region` gets the same factor. The outbound value is the result of `cursor_position`. Two helpers of your own cover this, such as `to_display()` for inbound and `to_screenshot()` for outbound; TypeScript drivers spell them `toDisplay()` and `toScreenshot()`.

```python
def cursor_position(
    self, context: BetaToolsetCallContext, input: BetaComputerCursorPositionInput
) -> BetaComputerCursorPositionResult:
    x, y = to_screenshot(*self.display.cursor())  # display is your own wrapper
    return BetaComputerCursorPositionResult(x=x, y=y)
```